Inbox-manager, the email triage skill in Anthropic's Small Business plugin, has a default for messages that fit none of its handoff categories: they stay in inbox-manager and get triaged normally. The categories that do lead elsewhere are vendor bills and similar documents (`ap-processor`), inbound inquiries (`speed-to-lead`), customer replies about overdue invoices (`invoice-chase`), and attached contracts (`contract-review`).